**Decision guide: which Zoom classic OAuth scope covers a delete or other change?**

The Zoom plugin for Claude keeps a reference, `classic-scopes.md`, that matches Zoom's classic OAuth scopes to their associated APIs. Start from the object that the app changes.

**A Zoom IQ conversation.** Deleting by conversation ID falls under `iq_conversation:write` and `iq_conversation:write:admin`. The same two scopes cover moving a conversation from one host ID to a new host ID by conversation ID. They also cover both ways of adding a conversation: by file ID or download URL, and by meeting record URL or meeting UUID.

**An activity on a Zoom IQ deal.** Choose between `iq_deal:write` and `iq_deal:write:admin`, both described as "View and manage deal activities". Delete activity from the deal is their only listed write API. The rest of their list is List deals, Get deal information, Get deal activities and the deprecated versions of all four APIs.

**A Zoom IQ team.** Delete Team sits under `iq_team:write:admin` ("team resource read&edit"). That scope also handles creating, renaming and moving a team to a new parent, assigning or unassigning members and managers, and granting or removing additional access for the current team or target teams.

**A meeting or webinar summary.** The Zoom Meeting group offers `meeting_summary:write` ("View and manage your meeting summaries") and `meeting_summary:write:admin` ("View and manage all user meeting summaries"). Delete a meeting or webinar summary is the one API listed under each.

**A Zoom Quality Management interaction.** `qm_interactions:write` and `qm_interactions:write:admin` are both described as "Manage the interactions." No associated APIs are listed for either, so the reference does not show which operations they cover.